**Need the pause procedure as numbered steps for an on-call card.**

*Self-hosted Claude Managed Agents, for agents flagged by risk detection. Exact button names, please.*

Three steps:

1. Go to the page that lists the agent's findings, click **Pause agent**, and confirm.
2. Apply the fix, then update the agent's existing sessions, since they keep the tools they started with.
3. Click **Resume**, and confirm with **Resume agent**.

Print a warning above step 1. The pause stops all running sessions, blocks new ones, and ends the sandboxes of all of the agent's sessions. Step 3 does not restore those sandboxes, so whoever is on call should decide with that in mind before confirming the pause.